Rotating a key, issuing one key per user, or sending an invalid value from your bootstrap server (the endpoint that returns each user's Claude Desktop configuration) can each create a mismatch with the inference connection in a device's own configuration. Mismatches in workspace, project, region, address, or provider are other examples. Fixing an invalid value isn't the last step, because users then need to restart the app. Claude Desktop treats these cases as a different connection, which on 20.24353.0 or later holds the launch until the server provides a valid one.